**Q: We're on Google Cloud (Anthropic managed). To validate an external key, do I call api.anthropic.com with an Anthropic API key like everyone else?**

Both the host and the credential differ. On Google Cloud (Anthropic managed), the Claude API's Validate External Key request goes to `claude.googleapis.com` and authenticates with a gcloud application-default access token instead of an Anthropic API key:

```bash
curl https://claude.googleapis.com/v1/projects/$ANTHROPIC_GOOGLE_CLOUD_PROJECT/locations/global/claudeOrganization/invoke/v1/organizations/external_keys/$EXTERNAL_KEY_ID/validate \
    -X POST \
    -H 'Content-Length: 0' \
    -H 'anthropic-version: 2026-10-21' \
    -H "Authorization: Bearer $(gcloud auth application-default print-access-token)"
```

Fill in `ANTHROPIC_GOOGLE_CLOUD_PROJECT` with your project and `EXTERNAL_KEY_ID` with the ID of the External Key. The request is a POST with an empty body, and it checks the external key config against the customer's KMS.